Lists of records need two levels of schema: one for a single record and one for the object holding them. For Claude's structured outputs (responses matching a JSON schema), the Claude Ruby SDK handles this by nesting models. Define the record class first, then reference it from an outer `Anthropic::BaseModel` subclass by placing its name in the brackets of `Anthropic::ArrayOf`.

```ruby
class FamousNumber < Anthropic::BaseModel
  required :value, Float
  optional :reason, String, doc: "why is this number mathematically significant?"
end

class MathLesson < Anthropic::BaseModel
  required :topic, String
  required :examples, Anthropic::ArrayOf[FamousNumber]
end
```